**Liquid handler measurements in ASM**

A liquid handler measurement in the Allotrope Simple Model (ASM) represents one complete transfer, aspirate plus dispense, according to the field classification guide of the instrument-data-to-allotrope skill (Bio-Research plugin). Writing separate records with a `transfer type` of "Aspirate" and "Dispense" is wrong. The single record's `sample document` holds the well and plate identifiers for both ends:

```json
{
  "measurement identifier": "TRANSFER_001",
  "sample document": {
    "source well location identifier": "1",
    "destination well location identifier": "2",
    "source well plate identifier": "96WP001",
    "destination well plate identifier": "96WP002"
  },
  "aspiration volume": {"value": 26, "unit": "μL"},
  "transfer volume": {"value": 26, "unit": "μL"}
}
```